**Q: I heard the Anthropic Go SDK follows the `omitzero` JSON rules from Go 1.24. So a 1.24 toolchain is enough to use it, right?**

No. The Anthropic Go SDK, the library that Go applications use to call the Claude API, requires Go 1.25 or later. The 1.24 number describes something else: the SDK's request fields follow the `omitzero` semantics of the `encoding/json` release in Go 1.24+, which govern when zero values are left out of a request. The minimum version for the library itself is one release higher.

Move the project to Go 1.25 or any later version, then install the SDK:

```bash
go get github.com/anthropics/anthropic-sdk-go/v2
```